**Handling two block kinds in one pass over a beta Claude reply (C#)**

Any of 18 variants can occupy a slot in the content of a beta response, so code must test each element before using it. A program interested in compaction and tool calls chains two tests, each an `if` whose `out` variable receives the narrowed block. The Anthropic C# SDK supplies these tests as the `TryPick*` methods of `BetaContentBlock`, the union type in the `IReadOnlyList<BetaContentBlock>` at `BetaMessage.Content`.

```csharp
foreach (BetaContentBlock block in resp.Content)
{
    if (block.TryPickCompaction(out BetaCompactionBlock? compaction))
    {
        // Content can hold secrets: don't show or log it
        Console.WriteLine($"compacted: {compaction.Content is not null}");
    }
    else if (block.TryPickToolUse(out BetaToolUseBlock? tu))
    {
        int a = tu.Input["a"].GetInt32();
    }
}
```